**`validate_archive`: one file part, nothing else**

`validate_archive` in the Claude Enterprise Plugins API expects `multipart/form-data` containing a single part called `archive`, sent as a file part with a file name. Additional form fields are not accepted. The file is a `.zip` of the marketplace directory, no larger than 32 MB, compressed with DEFLATE or STORE only, with contents at the root or inside one wrapping folder like a Git host's download. The Python SDK takes a file opened in binary mode:

```python
client = anthropic.Anthropic()

with open("marketplace.zip", "rb") as archive:
    report = client.organization.plugin_marketplaces.validate_archive(archive=archive)
```